**Dozens of finished-looking threads in the sidebar**

A scouting app for a football club shows every agent thread in a sidebar. During a review of a whole season's match reports the list grows long, so the developer adds a timer that archives threads that seem quiet. Its requests come back as 400s.

Those threads belong to a workflow run, which in Claude Managed Agents (beta) is the server's background execution of a program that the agent wrote. Archiving one of a run's threads returns 400 with `error.details.error_code: "workflow_run_open"` while the run is open. It makes no difference whether the run is running or idle. The only exception is a thread that the server has already archived.

The developer can remove the timer, because the server archives a run's threads itself. Archived threads still appear in the thread list with the status `terminated`, so the sidebar can hide them by that status.